A Claude API cost total that looks a hundred times too large usually points to cents being read as dollars. The legacy `GET /v1/organizations/cost_report` endpoint states costs in the smallest unit of the currency, so `"123.45"` means $1.23. The value also arrives as a decimal string and not as a JSON number. The field in question is `amount`, paired with `currency`, and `"USD"` is at present the only code that `currency` holds.